**Q: For bulk enrollment with the Common Room plugin, am I right that I see a preview and approve the whole batch once?**

Yes, that is how the Common Room plugin's `contact-actions` skill works. It builds an audience from named contacts, a segment, a filter or a signal, adds exclusions, and shows you the count and a sample. With one approval, it then enrolls the contacts in a sequence or campaign, adds them to a call list, or exports them to the CRM.

Afterward it reports results per contact and offers fixes for any failures. Sequence enrollment, call lists and CRM export must first be turned on by a workspace admin under Settings → OAuth clients → Allowed actions.